When the Claude API key is already stored in the `ANTHROPIC_API_KEY` environment variable, TypeScript code does not need to pass the key explicitly. A constructor call with no arguments is enough:

```typescript
const client = new Anthropic();
```

This short form works because the Anthropic TypeScript SDK takes its key from that variable by default. Writing `apiKey: process.env["ANTHROPIC_API_KEY"]` in the options of `new Anthropic(...)` only spells out the same behavior.